**Checking how much of a gateway limit is left**

Someone working in Claude Desktop through an LLM gateway has two ways to learn where they stand against their limits, provided that the gateway reports them and the authentication method supports it. As a limit gets close, a notice appears above the message box. For the details, namely how much they have spent, what share they have used and when the limit resets, they open **Settings > Usage**.